Two colleagues at an architecture firm each linked Claude to a private server, and both see encryption errors with different wording. Both used the `/create-docker-mcp-tunnel` command from the mcp-tunnels plugin, which generates a CA (certificate authority) and a server certificate for an Anthropic MCP tunnel.

The first sees `tls handshake failed ... unknown certificate authority`. That means the CA is not registered on this tunnel or was revoked. She fixes it by re-uploading `data/ca.crt` in the Claude Console, on the tunnel detail page under **Certificates** → **Add certificate**.

Her colleague sees `tls handshake failed ... bad certificate`. Here the trouble is the server certificate: either its SAN (subject alternative name) does not match `*.<tunnel-domain>`, or it has expired. He regenerates the server certificate with the correct `TUNNEL_DOMAIN`.